**Q: We have two production deployments on Amazon Bedrock, one Opus and one Sonnet. I'd like them in Claude Code's `/model` list under friendly names, but I don't want to lose the normal choices. Could you show me the JSON?**

Put a `modelPicker` block in `managed-settings.json` (Claude Code v2.1.242 or later):

```json
{
  "modelPicker": {
    "options": [
      { "model": "us.anthropic.claude-opus-4-8", "label": "Opus (production)" },
      {
        "model": "us.anthropic.claude-sonnet-4-6",
        "label": "Sonnet (production)",
        "description": "Day-to-day work"
      }
    ]
  }
}
```

Because `replaceBuiltInOptions` is left unset, these rows are added after the built-in lineup, although a listed model that the built-in lineup already covers is skipped. The Opus row has no `description`, so Claude Code gives it a generic second line.